**Compose restore, scaled setup. Does "start only the server" include the load balancer?**

For a self-hosted Claude Managed Agents stack that uses `docker-compose.scale.yml`, yes. When a database restore reaches the point of starting the old server, append the `lb` service to the command so that the load balancer comes up alongside it:

```bash
docker compose up --build -d cma-server lb
```

A stack without that file runs the plain `docker compose up --build -d cma-server`. Either way, the sandboxes stay down at this stage so that you can correct the restored records before the rest of the stack starts. An old release earlier than 0.16.0 has earlier service and command names, so use those instead.